A progress label such as "about 500 tokens of thinking" needs an accumulator in the client, because the Claude API streams increments and leaves the adding to the app. Each increment roughly covers the reasoning since the last one, and some events have `null` instead of a number. The label will also update unevenly, and a quiet stretch doesn't mean that the response is stuck. The increments come from `estimated_tokens` on `thinking_delta` events, a beta field enabled by the `thinking-token-count-2026-05-13` header.